A partner in New York and a solicitor in London are each starting an AI usage policy, and each wonders what published material the draft will lean on. The policy-starter skill in the ai-governance-legal plugin, from Anthropic's claude-for-legal repository, gives Claude a different list for each, because it drafts from published model policies chosen by jurisdiction rather than from invention.

For US organizations it lists ABA Formal Opinion 512, state bar guidance (the skill says CA, FL, NY and TX all have published AI guidance), the ILTA model policy, CLOC templates, and AI policies published by peer firms. For the UK it lists the Solicitors Regulation Authority risk outlook, Law Society AI principles, ICO AI guidance and Bar Council guidance. Claude is told to run web searches for the most recent versions before drafting.